**Q: Mid-session, my agent's sandbox script asks the Claude API for a summary and the agent acts on the reply. If the script must go, how does the agent get that answer?**

Give the agent a custom tool. In Claude Managed Agents (beta), that is the replacement for a `limited` sandbox call whose result the agent needs during the session. Your application runs the tool, so the Claude API call happens outside the sandbox.

Design it with three properties:

- **Narrow:** it does the one job, here producing the summary.
- **Run by your application:** sandbox code no longer makes the call.
- **Checked:** your application checks the tool's input.

Don't keep the script by switching it to a credential from the session's organization, because the agent's tool settings, approvals and budget wouldn't apply.